Midway through moving a nonprofit to a new login service, Ahmed has reached the point of cutting Claude's link to the old one. He assumes he can restore the link if something goes wrong.

He can't. Deleting a Claude or Claude Console organization's single sign-on (SSO) connection cannot be undone. It also signs out everyone with an email address on the organization's verified domains. Those people can sign in via email link until Require SSO is turned back on.

As the fourth step of switching identity providers, Ahmed first turns off "Require SSO for Claude" and "Require SSO for Console" if they're on, since people can otherwise be blocked from signing in until the change takes effect. He then clicks "Manage SSO," selects "Delete connection" under Danger zone, and confirms by typing:

```
DELETE CONNECTION
```